Tool use involves a cycle: send a request, check whether the response calls a tool, run that tool, and return its result to the model. The Anthropic Python SDK can run this cycle for a developer. Each pass through the loop makes an API request, and if the response calls one of the supplied tools, that tool is run and its result reaches the model on the following pass. The helper responsible is the tool runner, `client.beta.messages.tool_runner`, which sits in the SDK's beta namespace and is driven by `for message in runner:`.